**Finding out what Claude Code has remembered on its own**

Claude Code can save notes about your preferences and corrections without you writing them, through a feature called auto memory. When you don't know what those notes contain, the way in is this command:

```text
/memory
```

The notes are markdown files. To read one, change it, or remove it, look for an entry named **Open auto-memory folder** and choose it if it is shown.